A session with a mounted CSV and an attached repository produces a mixed resource list. Managed Agents allows both kinds, files and GitHub repositories, so the Anthropic Java SDK models every list entry as a discriminated union whose variant has to be checked. Code tests the variant, converts the entry, and only then reads `id()` and `_type()`. For repositories the methods are `isGitHubRepository()` and `asGitHubRepository()`; for files they are `isFile()` and `asFile()`. The list comes from a beta call.

```java
for (var entry : client.beta().sessions().resources().list(session.id()).data()) {
    if (entry.isGitHubRepository()) {
        var repo = entry.asGitHubRepository();
        System.out.println(repo.id() + " " + repo._type());
    } else if (entry.isFile()) {
        var attached = entry.asFile();
        System.out.println(attached.id() + " " + attached._type());
    }
}
```